A data engineer named Wen is deep in a long Claude Code conversation and has just enabled a plugin that brings its own MCP server. She asks Claude Code to pick up the change, and it holds back, warning that her next message would re-read the whole conversation instead of using the cache. She wants the plugin's tools now and accepts that cost.

The `--force` flag of `/reload-plugins` covers her case. It tells Claude Code to apply the reload even when doing so would invalidate the prompt cache. The dashes are optional, so either of these lines does the job:

```text
/reload-plugins --force
/reload-plugins force
```

After a forced reload of this kind, her next message re-reads the conversation without the benefit of the cache.